**Our sandbox policy restricts files and hosts. Does it apply when Claude reads a file with its own tool instead of a shell command?**

No. In Claude Code, the Bash sandboxing policy that you deliver through managed settings is aimed at Claude's shell commands. Claude's file tools and web tools run outside that policy's limits on files, hosts, and credentials, so the sandbox rules don't govern what they open or fetch. As an administrator, you control those tools by adding permission rules. A `Read` deny rule is one example: add it for a location that Claude's file tools shouldn't read. If you want a path off limits to both shell commands and file tools, cover it in both the sandboxing policy and your permission rules.